**GitHub integration: lost repository access**

Claude's GitHub integration follows your access to a repository. If you lose that access, you can no longer view the repository's contents in the Claude projects where it was added, and the repository preview is removed. Your conversation history remains. A project here is a Claude workspace in which a set of chats share the same background documents.